Five kinds of macOS application are sketched for developers working with the Zoom Video SDK. They are a pro desktop collaboration client, a broadcast control workstation, a support command center, creative studio review rooms, and internal operations and runbooks. Each gets two short bullet points describing its features. The list is the "macOS High-Level Scenarios" reference of the Zoom plugin, the partner-built Claude plugin found in the GitHub repository anthropics/knowledge-work-plugins.